Rung 3 of the normalization ladder in Claude for Manufacturing's `data-consolidate` skill normalizes punctuation, so `PN-4471-B`, `PN_4471_B` and `PN4471B` collapse to one comparison form. A lost part prefix, such as `4471B` against `PN-4471-B`, collapses too, but only where exactly one part on the `parts` tab matches once its prefix is dropped, and the prefix is named in the log. Where two or more parts would match, as with `PN-4471-B` and `AX-4471-B`, the rung matches nothing. The record is reported with every candidate, and the plant says which is meant.